**Honestly, I just inherited this integration. What are session transcripts in the Claude Compliance API meant for, and what's inside one?**

They support two uses: eDiscovery (electronic discovery) exports and data loss prevention (DLP) enforcement. The intended readers are compliance reviewers at Claude Enterprise organizations, the only organizations that can call these endpoints.

A session is a single conversation with Claude in an app or agent such as Cowork or Claude Code. Its transcript is that conversation as a sequence: the user's prompts, the assistant's responses, the tool calls, and the tool results. A transcript therefore shows what Claude did with tools as well as what was said. Coverage of some products is in beta.